An office manager tells Claude, with the Zoom plugin installed, that he needs to manage the whole life of his team's Zoom meetings: setting them up, changing them and removing them when plans fall through.

For a request like this, the zoom-mcp skill in the Zoom plugin (from Anthropic's knowledge-work-plugins repository) tells Claude to route to the plugin's REST API skill. That skill is the file `rest-api/SKILL.md`, and the zoom-mcp skill also refers to it as `zoom-rest-api`. The reason given is that the current Zoom MCP surface has no deterministic tools for meeting CRUD, meaning the create, list, update and delete operations on meetings. Since the office manager's need is meeting lifecycle management, the zoom-mcp skill directs Claude away from the MCP tools and over to `zoom-rest-api`, where those operations are performed.